After exporting LLM gateway variables, two questions remain inside Claude Code: are requests going to the gateway, and is the gateway credential in use instead of a saved claude.ai login? Launch `claude` in that same shell, send a message, and open the **Status** tab with `/status`. Routing is confirmed when your gateway address appears on the `Anthropic base URL` line, and a missing line means the session never received the variable. The credential is confirmed when the variable you chose is named on an `Auth token` or `API key` line.